A computer-vision student is setting up a Windows program that will read video frames from a Zoom session. While filling in the initialization settings, she reaches three options about where incoming media data is kept and isn't sure what to choose.

These are the raw data memory modes of the Zoom Video SDK for Windows, one each for video, screen share and audio. The Zoom plugin's video-sdk/windows skill says to always use heap mode for all three:

```cpp
init_params.videoRawDataMemoryMode = ZoomVideoSDKRawDataMemoryModeHeap;
init_params.shareRawDataMemoryMode = ZoomVideoSDKRawDataMemoryModeHeap;
init_params.audioRawDataMemoryMode = ZoomVideoSDKRawDataMemoryModeHeap;
```

The reason given is that stack mode can cause issues with large video frames. Here `init_params` is the `ZoomVideoSDKInitParams` structure she passes to `initialize()`.